Dana has just spent ten minutes answering questions about how her housing clinic runs, and she wants to know where those answers went so she can open them later. She was using `/legal-clinic:build-guide`, a skill in the legal-clinic plugin of Anthropic's claude-for-legal repository that helps a supervising attorney write a guide for one practice area.

The skill writes the guide to this path:

```
~/.claude/plugins/config/claude-for-legal/legal-clinic/guides/<practice-area>.md
```

If the `guides/` directory doesn't exist yet, the skill creates it. That file is the skill's output. In the skill's own words, "The conversation with the supervisor is the interview; the written guide is the artifact." Dana's chat gathered her answers, and the markdown file at that path is what the student-facing skills read.